Priya leads a four-person engineering team, and her backlog holds a ticket to make an agent run by itself every Monday morning. Before assigning it, she wants to know whether Anthropic offers this already and how mature the feature is.

It does. On June 9, 2026, Anthropic announced scheduled deployments for Claude Managed Agents. A scheduled deployment starts a new agent session on a cron schedule, which is a recurring timetable, and the developer has no scheduler to build or host.

Two conditions matter for Priya's planning. The feature was released in public beta, so she should record that status in the ticket. Its account type is API, so her team would use it through an API account. With those noted, she can rewrite the ticket from building a timer service to setting up a scheduled deployment with a weekly schedule.